**Where exactly are `tool_reference` blocks allowed in a tool result? I've now seen two different 400s about them.**

The Claude Messages API accepts them in one place: a call's single final result, with nothing else in its `content`. The two errors correspond to the two ways of breaking that rule.

A running result (`status: "running"`) or a late result (one that follows an earlier result of the same call) with such a block returns ``a `tool_result` that holds a `tool_reference` block``. This happens even when it's the only block, because a call that returns `tool_reference` blocks accepts one result only.

A single final result that puts text, an image, or a document beside the blocks returns `cannot be mixed with other content`. Wait until the tool has finished, then send the blocks alone.